Suppose a tunnel's certificate authority (CA) certificate has expired or been revoked. Anthropic then doesn't use it to verify the server certificate of your proxy, because only unrevoked, unexpired CA certificates of the tunnel count. If the tunnel has no CA certificate at all, Anthropic doesn't connect to it. Your organization keeps the private key of the CA and the private key of the server certificate. These rules belong to the TLS session, the encryption from Anthropic to your proxy in a Claude Enterprise MCP tunnel.